**Q: Custom skill uploaded with the Python SDK. What do I keep from the response?**

Keep the skill ID, because later Messages requests use it to refer to the skill. The Claude Cookbook tutorial on custom skills (October 15, 2025) stores that ID in a variable and prints `latest_version_id`, the skill's version, to confirm that the upload worked. For its financial example it also prints `created_at`.

```python
skill = client.skills.create(
    display_name="Financial Ratio Analyzer",
    files=files_from_dir(skill_path),
)
financial_skill_id = skill.id
print(f"Skill ID: {financial_skill_id}")
print(f"Version: {skill.latest_version_id}")
print(f"Created: {skill.created_at}")
```

Here `client` is an `Anthropic` client and `files_from_dir` comes from `anthropic.lib`. The saved ID then goes into a `client.beta.messages.create` request as `container={"skills": [{"type": "custom", "skill_id": financial_skill_id, "version": "latest"}]}`.